Lena has clicked through every option on the Claude Tag settings page looking for somewhere to cap monthly spending, and she can't find it. She has started tracking costs in a spreadsheet instead.

The caps are elsewhere, which is easy to miss. For Claude Tag, the Claude that Team and Enterprise organizations run in Slack, spend limits live on the Usage page. It holds three things: the organization-wide limit for the month, the default limit for channels that have none of their own, and one row per channel showing spend against either its own limit or the default.

If Lena sees a row that reads `No spend limit` with no usage bar, someone set that channel's limit to none. The channel isn't unbounded, because the organization-wide limit still applies to it, and that is the only limit that does.